An internet provider's support bot runs a five-minute line diagnostic in a minority of chats. Its developer plans to keep the tool list lean and to add the entry that lets Claude wait only at the moment a diagnostic starts.

That entry is the wait tool of async tools on the Messages API, available on Claude Opus 4.8 and newer models. Inserting it mid-conversation changes `tools`, which invalidates the prompt cache and can affect earlier thinking blocks.

Declare it on the first request of each conversation instead, and keep it on every later request that sends `tools`:

```json
{ "type": "wait_20261101", "name": "wait", "max_wait_seconds": 600 }
```

There is one consequence to plan for. With the entry present, Claude can call `wait` in any response, including in chats with no diagnostic running, and the application has to answer those calls.